**How Anthropic's Claude Cowork study sorted work into categories**

For its study "How people are using Claude Cowork," Anthropic sampled 1.2 million sessions of Claude Cowork, the product that extends Claude Code's agentic capabilities to the chat interface, from May 11–31, 2026. Each session was placed in a taxonomy, a fixed scheme of 20 categories of work. The scheme classified a session by the work being done in it, not by the job title of the person doing that work.

Some categories nevertheless mapped cleanly onto recognizable knowledge-work functions. Research and intelligence work made up 6.4% of sampled sessions, data analysis and business intelligence 5.8%, sales and revenue operations 4%, and legal and compliance work 1.3%.

Other familiar functions could not be split out. Marketing, finance, and HR had no standalone categories. Anthropic said that these three are best represented by "business process and operations," the category covering tasks such as reconciling spreadsheets and building onboarding checklists. In Anthropic's view, the missing categories are likely part of why business process and operations occupied a third of all usage (33.4%).

The definitions mattered for a further reason. An automated system, not a human reviewer, applied the category labels, and Anthropic cautioned that any classifier could have errors. When a session could plausibly fit more than one category, the result depended on how the taxonomy defined those categories. Anthropic pointed to the taxonomy's granularity as the place where its definitions most affect interpretation.